**Claude Code colors look limited in tmux. Fix? And does setting the variable to 0 undo it?**

When `$TMUX` is set, Claude Code limits itself to 256 colors, because tmux won't forward truecolor escape sequences unless you configure it to. Getting 24-bit color takes two steps, in this order. First add this line to `~/.tmux.conf`:

```
set -ga terminal-overrides ',*:Tc'
```

Then give `CLAUDE_CODE_TMUX_TRUECOLOR` any non-empty value:

```bash
export CLAUDE_CODE_TMUX_TRUECOLOR=1
```

As for undoing it, `0` does not work, and neither does `false`. This variable differs from most on/off variables: both of those values are non-empty, so truecolor stays allowed. To return to the 256-color limit, unset the variable completely.